**Auditing five services before the move to `2026-10-21`: what header code should I grep for?**

*Mixed-language shop. I want to know which per-call header tweaks will break.*

Search for anything that sets or removes `X-Api-Key` on an individual request. This affects the Python, TypeScript, Go, PHP, and Ruby SDKs for the Claude API, and such code has to change. The reason is that under API version `2026-10-21` these SDKs send the API key as `Authorization: Bearer <key>`, so editing `X-Api-Key` no longer touches the header that carries the client's key.

Watch the override case closely. In Python, TypeScript, Go, and PHP, putting a different key in `X-Api-Key` for one request used to replace the client's key. It doesn't anymore: the client's key and your added key both go out.